`tags` on a project appears in the response of Get project details, a Compliance API endpoint for Claude Enterprise; List projects leaves tags out. The object behaves like the one on a chat, mapping each tag's key to its current value:

```json
{"cost_code": "CC-4410"}
```

It is never `null`. It is `{}` in cases such as a deleted project or an organization that isn't eligible for tags. When the API can't read the tags, the request fails with a 503 error.